A developer of a restaurant menu translator is writing the handler for a button that lets restaurant groups pay for their Claude usage. The browser will leave his site and return later, and he needs a way to show that his server began that approval.

With Linked billing (beta, Claude API), the first action after the click is to create two values on the back end. One is a `state` value, which he later compares with the callback's `state` to confirm that the same browser came back. The other is a PKCE code verifier, a random secret proving that his back end started the approval.

Both values are stored on the back end, tied to the browser session and to the customer's record. Only then does the handler send the pushed authorization request to `auth.claude.com`.